An inconclusive measurement does not end a latency change's chances on a Claude API workload. When the time saved cannot be separated from noise, or quality sits too near the bar for the noise to allow a verdict, the point estimate decides what happens next. A favorable estimate keeps the change as a candidate for the sets of changes tested together on the best configurations. A measured latency search marks a change in this position "can't tell".